A developer starting a fresh MCP tunnel integration should build on `/v1/tunnels`, which lives on the Claude API rather than the Admin API. This path is the replacement for the older organization-level route `/v1/organizations/tunnels/{tunnel_id}/certificates/{certificate_id}`, known as Get Tunnel Certificate, which fetched a tunnel's certificate by ID. The older route still serves existing integrations for now, but it is deprecated and disappears once the migration window is over.